Resource exhaustion attacks exploit the automated nature of AI agent operations, according to Anthropic's guide "Zero Trust for AI Agents," which lists them under tool and resource misuse. The mechanism the guide names is loop amplification, which causes agents to repeatedly call costly APIs. The result is denial-of-service conditions or billing spikes.